**Matching a streamed citation to its text block**

Text and citations for one content block share an `index` when Claude streams a Messages API response with citations enabled. The block opens with `content_block_start` and closes with `content_block_stop`. In between, words arrive as `text_delta` deltas. The reference to the document arrives in a `content_block_delta` whose `delta` has a `citation` object and the type `citations_delta`, as this abbreviated sequence for block 0 shows.

```sse
event: content_block_start
data: {"type": "content_block_start", "index": 0, ...}

event: content_block_delta
data: {"type": "content_block_delta", "index": 0,
       "delta": {"type": "text_delta", "text": "According to..."}}

event: content_block_delta
data: {"type": "content_block_delta", "index": 0,
       "delta": {"type": "citations_delta",
                 "citation": {
                     "type": "char_location",
                     "cited_text": "...",
                     "document_index": 0,
                     ...
                 }}}

event: content_block_stop
data: {"type": "content_block_stop", "index": 0}
```